# Questions and Answers on Claude Code 2.1.296 and 2.1.299

These questions cover changes that Anthropic's changelog lists for two releases of Claude Code, its agentic coding tool.

**I have an allow rule `mcp__a` for my MCP tools. After upgrading, it no longer covers my server called `a__b`. Is that a bug?**

No, it is an intended change in Claude Code 2.1.299. MCP allow rules now reach only the server they name, so `mcp__a` does not allow a server named `a__b` or one named `a_`. Write the rule with the server's whole normalized name in this form:

```
mcp__<server>__*
```

For your server, that gives `mcp__a__b__*`. The same release applied this narrowing to the `tools:` list in agent definitions: such a list takes only the tools of the MCP server it names. If a server's name contains `__`, list it as `mcp__<whole name>__*`.

**One of my skills vanished from Claude Code, and its folder name has an angle bracket in it. Related?**

Very likely. Starting with version 2.1.299, Claude Code no longer offers a skill or command whose file or folder name contains hidden characters, direction-changing characters, blank-like characters, `<` or `>`. It stays unavailable until you rename the file or folder so that those characters are gone. The `name:` field is handled a little differently: when it contains such characters, Claude Code ignores the `name:` value. Check both places, and remember that hidden and blank-like characters may not be obvious when you look at a name.

**If my `UserPromptSubmit` hook blocks a prompt that calls a custom slash command, do the shell commands embedded in that command still run? I assumed blocking stops everything.**

As of Claude Code 2.1.299, your assumption holds. That release moved `UserPromptSubmit` hooks so that they run before a skill or custom slash command expands, which means a hook that blocks the prompt also stops the embedded shell commands. One timing detail applies to skills that declare their own `UserPromptSubmit` hook in their front matter: in 2.1.299 that hook first runs on the prompt after the one that invokes the skill, so it does not see the invoking prompt itself.

**Which MCP protocol version do cloud session connectors negotiate, and can I turn the new behavior off?**

In Claude Code 2.1.299, MCP connectors in cloud sessions and in Remote Control were changed to negotiate MCP protocol version 2026-07-28 by default. The condition attached to that default is that it applies on installs that fetch no flags. You can opt out of it with this setting:

```
MCP_PROTOCOL_NEGOTIATION=legacy
```

The change is listed for those two kinds of connector, cloud session and Remote Control.

**I remember MCP tool descriptions being cut at 2,048 characters in Claude Code. Still the case?**

That figure is out of date. Claude Code 2.1.296 raised the default limit from 2,048 to 4,096 characters, both for MCP tool descriptions sent up front and for MCP server instructions. Version 2.1.299 then added an exception: tool descriptions and server instructions that come from Anthropic's first-party MCP servers at `api.anthropic.com` reach Claude in full and are no longer cut at 4,096 characters. The exception names only those first-party servers.

**We run Cowork cloud sessions in auto mode with a `PermissionRequest` hook that approves shell commands. What changed for us, and did anything change for Claude in Chrome?**

Two things changed in Claude Code 2.1.299. In auto mode in Cowork cloud sessions, a `PermissionRequest` hook can no longer approve shell commands or subagents; those prompts wait or are denied, so your hook will not clear them any more. The Claude in Chrome change concerns Cowork cloud sessions outside auto mode. There, when the safety classifier flags an action on an approved site, Claude in Chrome now asks you rather than refusing the action, unless managed settings apply.

**Why does the resume command shown when I quit Claude Code use a long ID now? It used to show the name I gave the session.**

Claude Code 2.1.299 changed that line for safety when pasting. The command printed at exit identifies the session by its ID and no longer by its name, so nothing in a session name can run when you paste the line. Worktree sessions got a related adjustment in the same release: when the long flags do not fit the terminal, the printed command uses `-w` and `-r`. If neither form fits for a kept worktree, rows above the command say where to run it.

**I write mods. My `turn.start` hook only fires for the main loop, right? Also, my exact-tree tests in `claude plugin test` just started failing.**

The first belief is no longer true. Since Claude Code 2.1.299, the `turn.start` mod hook also hears the turns of subagents and teammates. Use `e.agentId` to tell them apart; it is absent on the main loop. Your failing tests probably come from another 2.1.299 change: in `claude plugin test`, each mod's Box or Text root in a `ui.render` tree now carries `part: { plugin }` naming the mod, and exact-tree assertions must include it. The test command also fails a call to a mod's served `$` method that has not answered within ten seconds, as a session does.

**Does a `/btw` side question in a non-interactive session ever time out? And why did `/ultrareview` stop telling me to run `git add .`?**

Yes to the first: from Claude Code 2.1.299, a `/btw` side question in a non-interactive session returns a timeout error if it is still unanswered after 11 minutes. As for `/ultrareview`, the errors it shows when it can't upload a repository were reworded in the same version to drop the `git add .` suggestion. The reason given is that the command could stage or commit untracked files such as `.env`.

**I'm new to Claude in Slack. Will it post an introduction when we add it to our big company channel, and what does it do when it gets something wrong?**

The Claude Code 2.1.299 changelog lists three Claude Tag changes that cover this. Claude in Slack joins channels with more than 100 members quietly, without an intro message. When it corrects a message it got wrong, it edits that message in place and adds a short "Edited" note instead of striking through the old text. It also gained the ability to delete a canvas it created in a channel, which it does when someone asks it to.

**As a gateway admin, how do I get my CLI policy settings to apply in Claude Desktop's Code tab too?**

Use the `code` key, which Claude Code 2.1.296 added to the Claude apps gateway's `managed.policies[]`. It accepts the same settings as the `cli` key, and those settings are also applied in Claude Desktop's Code tab. Placement matters for one further effect: when `code` sits beside the `desktop` key, it turns on Claude Desktop's gateway mode.

**Can a subagent compact its context sooner than the main conversation? And I believe I can put all workflow agents on one model without touching other subagents.**

Both are possible as of Claude Code 2.1.296. That version added `autoCompactWindow` to subagent frontmatter and to `--agents` definitions, which lets a subagent auto-compact earlier than the main conversation's window. Your belief about workflow agents is correct: the same release introduced `CLAUDE_CODE_WORKFLOW_SUBAGENT_MODEL`, which runs every workflow agent on a single model while the other subagents keep the models they already have.

**Two annoyances: I'd like Claude Code to wait longer between retries on 529 errors, and I'd like Claude to read a big file whole. Any options?**

Claude Code 2.1.296 addressed both. A 529 is an overloaded request, and the environment variable `CLAUDE_CODE_OVERLOADED_RETRY_MAX_DELAY_MS` lets you set a longer maximum delay for the backoff used when retrying one. For large files, the Read tool gained an `allow_large` option. With it, Claude can read a text file past the usual size limits in a single call, under two conditions: it needs the whole file, and the context has room for it.

**Sonnet 5.5 cache reads show as $0.20 per million tokens in `/cost`, correct?**

That was the earlier figure. Claude Code 2.1.296 updated its cost calculations to price Sonnet 5.5 cache reads at $0.10 per million tokens, down from $0.20. The update covers four places: the `/cost` command, the status line, `--max-budget-usd` and the SDK's cost figures. The $0.10 rate is specific to Sonnet 5.5; cache read prices differ by model, so it should not be applied to other models.